**Q: If I run `/ip-legal:clearance` in provisional mode, the output is labeled so nobody mistakes it for a tailored run, right?**

That's correct. Provisional mode is the run on generic defaults that you get by saying "provisional" to the trademark clearance skill in the ip-legal plugin of Anthropic's claude-for-legal repository. The skill tells Claude to put the tag `[PROVISIONAL]` on the reviewer note and on every finding block. It also has Claude append this closing message:

> "That was a generic run against default assumptions. Run `/ip-legal:cold-start-interview` to get output calibrated to YOUR practice — your playbook, your jurisdiction, your risk appetite. 2 minutes."

The cold-start interview is the step that writes your practice profile.